**Retrieving a Managed Agents session with a gcloud token**

When the project and workspace belong in the URL and the credential is a gcloud application-default access token, a Managed Agents session lookup looks like this:

```bash
curl https://claude.googleapis.com/v1/projects/$ANTHROPIC_GOOGLE_CLOUD_PROJECT/locations/global/workspaces/$ANTHROPIC_GOOGLE_CLOUD_WORKSPACE_ID/invoke/v1/sessions/$SESSION_ID \
    -H 'anthropic-version: 2026-10-21' \
    -H 'anthropic-beta: managed-agents-2026-04-01' \
    -H "Authorization: Bearer $(gcloud auth application-default print-access-token)"
```

`$ANTHROPIC_GOOGLE_CLOUD_PROJECT` fills the `projects` segment and `$ANTHROPIC_GOOGLE_CLOUD_WORKSPACE_ID` fills the `workspaces` segment. This request is the beta Get Session endpoint as called on Google Cloud (Anthropic managed).